**whisper.cpp for verifying dialog placement**

whisper.cpp can serve as an inspection step in a video creation agent built on Claude. The agent's system prompt can instruct Claude to use the bash tool to run whisper.cpp and generate caption files with timestamps. Those timestamped captions let Claude verify the placement of dialog in the video. The step is an example of environment inspection, in which Claude observes what its actions produced so that it can catch errors early.